A sales operations developer is tracing a Cowork session in which Claude worked with a long account document through a connector, a link to an outside service. The transcript shows the connector call, but the document's body is missing. There is only a file path and a few lines of preview.

This is how the Compliance API represents connector text kept in a file. In local session transcripts, which cover sessions on users' machines for Claude Enterprise organizations, that text is not returned with the connector call. The call's `input` shows only a reference to the file. When a result was saved to a file, the result shows the file's path and a short preview.

Code that reads `/v1/compliance/apps/sessions/local/{session_id}/messages` should treat those two pieces as a pointer and an excerpt. Indexing the preview as the complete connector output would give the team misleading search results.